Paths such as `kubernetes/server/chart` and `kubernetes/server/Dockerfile` in the Kubernetes install commands for self-hosted Claude Managed Agents are meant to be run from one place. That place is the top directory of the release archive, once you have downloaded and extracted it. If you don't have the archive yet, ask your Anthropic account team, or, when your organization already has access, sign in to the Claude Console and switch to that organization.